**What a login below developer can reach in Claude Managed Agents through Terraform**

Someone without a developer role can still use a login with the Anthropic Terraform provider to work with Claude Managed Agents memory stores and memories on the Claude API. Skills are closed to that person: even reading one takes developer or higher. Switching to a workspace-scoped personal key doesn't remove role limits, since the key is bound by the owner's role as well, skills and environment reads included. The types involved are the beta `anthropic_beta_memory_store`, `anthropic_beta_memory` and `anthropic_beta_environment`, plus `anthropic_skill`.